**I assumed every action in Claude's browser toolset takes either x/y or an element reference. Should each handler support both?**

Only some members accept both. In the browser use tool (`browser_toolset_20260801`), a coordinate target is a viewport-pixel position, and a ref target is an element reference such as `ref_2` from `read_page` or `find`. The members split three ways:

| Accepted target | Members |
| --- | --- |
| Coordinate or ref | `left_click`, `right_click`, `middle_click`, `double_click`, `triple_click`, `hover` |
| Coordinate only | `left_click_drag` (both `from` and `target`), `left_mouse_down`, `left_mouse_up`, `mouse_move`, `scroll` |
| Ref only | `scroll_to`, `form_input`, `file_upload` |

Watch the similarly named pair: `scroll` works from a coordinate, whereas `scroll_to` needs a reference. Handlers that branch on `target.type` are needed for the six members in the first row.